Tools for complex visual inputs give Claude Sonnet 5.5 a way to crop an image, zoom in on it, or run code on it. With them, the model reads dense charts and technical drawings markedly more accurately. The benefit depends on effort, the setting that controls how much the model thinks. Charts gain at every effort level. Technical drawings gain only at `high` and above, and the largest improvement comes at `xhigh` and `max`.